Drone photos of a solar farm arrive in large sets, and an inspection app sends each set to Claude to spot damaged panels. The developer's only pre-flight check compares estimated tokens with the context window. One set passes that check with plenty of margin and still turns out too big to send.

Tokens are not the only ceiling on the Claude API. Request size limits apply separately, and a request with many images or large documents might reach them before it reaches the context window's token limit. A third ceiling is the count: up to 600 images or PDF pages per request, or 100 on models with a 200k-token context window.

The app's check should therefore test the request against the request size limits and the image count as well as the token estimate, and divide a photo set across several requests when any one is exceeded.